# Case study: two internal tools that HubSpot staff built as Claude artifacts

HubSpot, an agentic customer platform serving marketing, sales, and customer service teams, had nine leaders describe their use of Claude Cowork in a Claude customer Q&A. Alongside hundreds of marketers using Cowork, the Q&A highlighted multi-week internal builds shrinking to three hours. Two of the leaders built working tools as Claude artifacts and maintain them with skills, which are reusable workflows for repeated tasks.

## An enablement hub for the blog team

Tim B., Principal AI Technical Specialist, needed an internal AI enablement hub with walkthroughs, prompt frameworks, Loom tutorials and a polished UI. By his account such a project normally takes weeks. He built it as an artifact on HubSpot's enterprise plan, gated to HubSpot by default, and he created and iterated on the skills in a single Cowork session. The full V1 took about 3 hours.

Content enters the hub this way:

1. He records a Loom.
2. He pastes the transcript.
3. His skill turns it into a formatted walkthrough and links the video automatically.

All reference context sat in a local folder that Cowork could reach directly, so there were no upload loops and no re-establishing of context. An update, he said, now takes as long as recording a Loom.

## A dashboard of AI video tools

Oscar Estrada, Senior AI Creative Technologist, tracks every AI video tool his team is piloting on a dashboard artifact. A JSON file behind it holds the tool entries and their metadata. A Claude skill refreshes the dashboard periodically from notes, meetings and other web sources. Estrada credited Cowork's file system access and sub-agents as key to keeping the JSON file current.